No error marks the moment when Claude Fable 5.2's reasoning is removed after a model switch. Whether a classifier refusal fallback, a router, or a client-side retry caused the move, the API strips the thinking blocks that the receiving model can't read, completes the request, and charges nothing for those dropped input tokens. To see what was removed, add the beta header `thinking-binding-controls-2026-08-01`. Every dropped block then shows up with `reason: "model_binding_mismatch"` in `input_transformations`.